Extended thinking and adaptive thinking are two different thinking modes for Claude models. Extended thinking is the manual mode found on earlier models, set with `budget_tokens`. Adaptive thinking leaves the amount of thinking to the model, with the effort parameter steering it. Claude Fable 5.2, Claude Opus 5.6, and Claude Sonnet 5.6 always run adaptive thinking. Claude Haiku 5.5 supports adaptive thinking too, without the "always on" designation.